**Q: Token issuer selector in the Claude Console shows v1. Leave it?**

That depends on which tokens your Microsoft Entra audience app registration emits. When you choose the **Microsoft Entra** tile in the **Connect workload** wizard, which sets up Workload Identity Federation for the Claude API, **Token issuer** starts on v1. That default exists for tenants whose existing registrations emit v1.0 tokens. If your registration issues v2.0 tokens, as it does with `requestedAccessTokenVersion: 2`, change the selector to **v2.0 (login.microsoftonline.com)**.

Not sure which version you have? Decode a sample token and read its `ver` claim. The choice matters because the registered `issuer_url` must match the token's `iss` claim exactly, and a v2.0 token carries `https://login.microsoftonline.com/<TENANT_ID>/v2.0`.